**Getting the right context to Claude at the right time**

Having the right context surface when it is needed is the benefit that Anthropic's December 8, 2025 article on its legal team attributes to connecting Claude with a team's knowledge sources. The recommendation is addressed to lawyers taking up AI and rests on what product lawyer Mark Pike learned at Anthropic. Information kept in other systems has to reach Claude somehow, and the means recommended for pulling it in is the Model Context Protocol, abbreviated MCP.